A colleague trimmed the key-creation command for a karaoke-lyrics search tool, dropping the `--tags` line because labels seemed cosmetic. The developer who must register this Azure key with Claude wonders whether that matters.

It does. An Azure Key Vault key used as a customer-managed encryption key (CMEK) for Claude must carry the organization tag, and verification fails when the tag is absent. Its form is:

```text
anthropic-org-<ORGANIZATION_UUID>=true
```

`<ORGANIZATION_UUID>` is the Anthropic organization ID in lowercase, the UUID without the `org_` prefix.

Claude makes the comparison easy. On both Claude Platform and Claude Enterprise, the dialog box that asks for the key details displays the **Organization tag**. The developer checks the Azure key against that value before clicking **Add**. A missing tag can be set with `az keyvault key set-attributes`, whose `--tags` option replaces the current version's tags, so any worth keeping must be listed too.